**My Claude plugin was denied for the organization's library. Is that final?**

*An Owner turned down my request to publish. I don't know why, and I'm guessing I only got one shot.*

You get another try, and the explanation is available to you. Open the plugin's page in Claude: after a denial it shows the date and the reviewer's reason. **Publish to org** also becomes available again at the top of that page, so you can revise the plugin and submit a new request. Owners approve or deny submissions this way in Team and Enterprise organizations whose **Publishing** setting is **Requires review**.